The `type` field of a Skill entry, `"anthropic"` or `"custom"`, tells the Claude Messages API whether an Agent Skill is pre-built by Anthropic or uploaded by you. Both types can share one request, which must include the code execution tool. In this Python SDK example, `dcf_skill_id` holds the ID of a custom DCF analysis Skill that joins the Excel Skill `xlsx`.

```python
response = client.messages.create(
    model="claude-opus-5-6",
    max_tokens=4096,
    container={
        "skills": [
            {"type": "anthropic", "skill_id": "xlsx", "version": "latest"},
            {"type": "custom", "skill_id": dcf_skill_id, "version": "latest"},
        ]
    },
    messages=[{"role": "user", "content": "Build a DCF valuation model for a SaaS company"}],
    tools=[{"type": "code_execution_20250825", "name": "code_execution"}],
)
```